An inventory assistant for warehouses gets refused mid-answer, leaving text that ends in a newline and a tool call that never received a result. The developer wants a second Claude model to finish the answer and is about to paste the raw content back.

It needs cleaning first. Fallback credit (beta on the Messages API, header `fallback-credit-2026-07-01` on both requests) supports continuing when `stop_details.fallback_has_prefill_claim` is `true`. Remove tool calls without results, and afterward strip trailing whitespace. With the Python SDK, where `response` is the refusal:

```python
def continuation(content):
    blocks = [block for block in content if block.type != "tool_use"]
    if blocks and blocks[-1].type == "text":
        blocks[-1] = blocks[-1].model_copy(update={"text": blocks[-1].text.rstrip()})
    return {"role": "assistant", "content": blocks}

messages = [*messages, continuation(response.content)]
```

Filtering comes first, so the trim applies to whichever block ends up last, provided it is `text`. Send these messages with the refusal's token as `fallback_credit_token`.